Earlier models set to their highest effort levels were often equaled or beaten in Anthropic's testing by a newer model set to lower effort, the setting that trades some planning for a quicker response. That newer model was Claude Fable 5. The finding is Anthropic's, it is qualified by the word "often," and it was published on July 16, 2026 in an article about using the model in Claude Cowork.